A plugin entry's `headersHelper` command, which prints the HTTP headers for that plugin's archive download, is tied in Claude Code to installing or updating that one plugin by itself. On any other operation Claude Code doesn't run the command and doesn't download the archive. An installed plugin therefore remains at the version it has, and a plugin that wasn't installed remains uninstalled.